The Claude API offers the advisor, a model that guides an executor model mid-generation, as a beta in both the Messages API and Managed Agents. The two share an identical model list:

- Claude Fable 5.2, 5.1 and 5
- Claude Mythos 5.2, 5.1, 5 and Mythos Preview
- Claude Opus 5.6, 5.5, 5, 4.8, 4.7 and 4.6
- Claude Sonnet 5.6, 5.5, 5 and 4.6
- Claude Haiku 5.5 and 4.5

With the advisor tool, each executor accepts only certain advisors.